Consistency is a success criterion that applies when Claude summarizes multiple legal documents: the model should maintain the same structure and approach in each summary. Conciseness is another criterion and concerns what a summary keeps. Under it, the summary should condense the legal document to its essential points, and no important details should be lost along the way.